A security vendor that wants Claude Enterprise customers to be able to point their organization at its platform can build an integration for that purpose. Anthropic said on August 5, 2026 that this is possible because the protocol involved is webhook-based and its schema is documented. The integration connects the vendor's platform to Anthropic's beta inline data loss prevention feature, inference hooks.